# `ANTHROPIC_API_KEY` in the Rust MCP client

`ANTHROPIC_API_KEY` is the environment variable from which the Rust client in the Model Context Protocol (MCP) "Build an MCP client" tutorial, docs version 2026-07-28, takes its Anthropic API key. The `request_model` helper reads it on every call and fails with the message "ANTHROPIC_API_KEY is not set" when it is missing. With the key in hand, the helper posts the request to `{base_url}/v1/messages`.

```rust
let api_key = std::env::var("ANTHROPIC_API_KEY").context("ANTHROPIC_API_KEY is not set")?;
```